Claude Tag, which is Claude working in Slack, can read a link you paste, such as a Google Doc or a webpage, under either of two conditions. The first is that your admin allowed that site for the channel. The second applies to a file behind your own login, which Claude can read if you have allowed it to use your own claude.ai connectors. When neither condition is met, Claude tells you it can't reach the link.